**What stays outside an agent's sandbox**

Three things are kept away from the place where an agent's code executes: the agent loop, the session history, and the secrets stored in vaults. Anthropic arranges this by splitting the agent into "hands," the sandbox that runs the code, and a "brain," the harness that makes the calls to Claude. This deliberate split is one of the four security principles of Claude Managed Agents.